AI Fluency for students, a Claude Academy course, is the result of a long partnership between Anthropic and two professors: Rick Dakan from Ringling College of Art and Design and Joseph Feller from University College Cork. The course is based on The AI Fluency Framework by Dakan and Feller.